Delete and export start switched off when Claude is connected to a Chatbase workspace, so they are unavailable unless the user enables them. The user also decides permissions separately for each resource and can limit the connection to read-only access. These are the access settings of the Chatbase MCP server, which Chatbase lists in the Claude marketplace as its official customer support connector.